**Web Search in Claude: typical career-planning lookups**

Web Search is the Claude feature that lets Claude search the web for current information. In career planning it suits quick, specific lookups, including details on target companies, recent industry events, and potential skill-building programs. A student aiming for a product manager role could use it to check a detail about a company on their target list. Web Search should be enabled for these lookups, except in the new Claude experience, which has no such toggle and where Claude searches the web when it helps.